**I'm pretty new to this. I grabbed the Slack app for Claude Managed Agents from claude-quickstarts, and a coworker who ran the older copy told me to put my settings in `.env.local`. Which file does it actually use?**

Use `.env`. Your coworker's advice matches the old version of the Slack × Claude Managed Agents app, which lived in `anthropics/claude-cookbooks` and read its configuration from `.env.local`. The version in `anthropics/claude-quickstarts`, under `managed-agents/slack`, reads configuration from `.env` instead. Your coworker's other setup habits may be out of date too: `bun run setup` is gone in favor of `./agents/setup.sh` and the `ant` CLI, and the Anthropic webhook route is now `/managed-agents/webhook`, not `/cma-webhook`.